An MCP (Model Context Protocol) chatbot client in Rust does more than speak the protocol through the `rmcp` SDK crate. In the 2026-07-28 tutorial, calls to the Anthropic Messages API go through `reqwest` 0.13 with its `json` feature, and structured tool results are checked with `jsonschema` 0.59. The request and response types rely on `serde` 1.0 with `derive` and on `serde_json` 1.0.151. The remaining dependencies are `tokio` 1.53 with `full`, `anyhow` 1.0.104 and `dotenvy` 0.15.7.

```toml
reqwest = { version = "0.13", features = ["json"] }
serde = { version = "1.0", features = ["derive"] }
tokio = { version = "1.53", features = ["full"] }
```